A product manager at a small agency runs sprint planning in Zoom meetings. She wants an in-meeting board where a card moved by one teammate moves on everyone's screen at once, and she asks whether an app running inside Zoom can behave that way.

The `zoom-apps-sdk` skill in the Zoom plugin for Claude, published in Anthropic's knowledge-work-plugins repository, describes the feature that fits: Collaborate mode in Zoom Apps. According to the skill, Collaborate mode provides real-time shared app state across all meeting participants. Participants share one app experience simultaneously, which the skill sums up as "like Google Docs for Zoom Apps." When one user makes a change, all participants see it in real time. For the planning board, that means a card one person moves appears in its new place for the other attendees. The host begins the shared session with `zoomSdk.startCollaborate()`.